**A chart that the lite report lacks: file, name and location**

With the lite report in the `claude-api` skill's eval tooling, a user might ask for a chart or for the diff on the page. The answer is a single static HTML file that carries everything it needs. Give it a distinct filename, because it must never be called `report.html`, and link to the builder's report for whatever the new page leaves out. Both the file and its build script are saved side by side in the flow directory, the folder for that eval or hillclimb flow.